How should a backend hand over a big job and know when to hang up? A developer at a used-car marketplace wants a Claude Managed Agents (beta) agent to rewrite hundreds of listings, and the agent will use dynamic workflows, starting workflow runs for the many pieces.

The client opens the session's event stream first and then sends the task text. It leaves the loop in only two cases: an idle whose stop reason is `end_turn` while no run is open, or the session terminating. In Python, with `task` holding the request:

```python
open_runs: set[str] = set()
with client.beta.sessions.events.stream(session.id) as stream:
    client.beta.sessions.events.send(
        session.id,
        events=[{"type": "user.message", "content": [{"type": "text", "text": task}]}],
    )
    for event in stream:
        match event.type:
            case "workflow_run.created":
                open_runs.add(event.workflow_run_id)
            case "workflow_run.status_ended":
                open_runs.discard(event.workflow_run_id)
            case "session.status_idle":
                if not open_runs and event.stop_reason.type == "end_turn":
                    break
            case "session.status_terminated":
                break
```

This version keeps waiting at every other idle and answers no tool calls.